**What replaces server-side fallbacks on Vertex AI?**

*Our platform team is choosing among Vertex AI, Microsoft Foundry and Claude Platform on AWS. My TypeScript prototype on the Claude API rescues `claude-fable-5-2` refusals using the beta `fallbacks` parameter. Will any of them take it?*

Don't count on it. The server-side `fallbacks` parameter, which has the API re-run a declined request on a fallback model inside the same call, is unavailable on Vertex AI, Microsoft Foundry and Amazon Bedrock. For Claude Platform on AWS the status is a little different: Anthropic's docs don't list the parameter there.

On all four platforms the alternative is client-side. Register `betaRefusalFallbackMiddleware` on the TypeScript SDK client instead of sending `fallbacks` in the request.